To help employees draft self-reviews, the venture capital firm Airtree draws on what it already records in Notion: goals, metrics, one-on-ones and the firm's performance framework. That material is triangulated into a picture of performance, wins and areas to improve, measured against the firm's frameworks and goals. The tool doing this is Claude Cowork, working from a detailed prompt that Airtree's Head of People created, as Partner Jackie Vullinghs described it to Anthropic.